# Troubleshooting: Collecting Output Files from a Claude Managed Agents Session

These entries cover the Python SDK's beta file calls, used to fetch what an agent wrote during a Claude Managed Agents session. All of them concern this listing call:

```python
files = client.beta.files.list(
    scope_id=session.id,
    betas=["managed-agents-2026-04-01"],
)
```

**Symptom: `files.data` is empty right after the agent finishes.**
Output files are indexed with a short delay. Roughly 1-3 seconds can pass between the `session.status_idle` event and the moment the files appear in the list. Repeat the call once or twice before concluding that nothing was written.

**Symptom: the file is still missing after retries.**
Check where the agent saved it. The directory for outputs is `/mnt/session/outputs/`, and files written there are the ones you list and download afterward. Confirm too that `scope_id` holds the ID of the session that did the work and that `betas` contains `"managed-agents-2026-04-01"`.

**Symptom: the list holds files that the agent never wrote.**
This is expected. A session-scoped listing also includes the input files that you mounted into the session. Test `f.downloadable` and skip entries where it is false.

**Symptom: you have the entries but nothing on disk.**
Listing does not save content. Fetch each file by ID and then write the result locally:

```python
for f in files.data:
    if not f.downloadable:
        continue
    file_content = client.beta.files.download(f.id)
    file_content.write_to_file(os.path.join(out_dir, f.id))
```

In this loop `out_dir` is an existing local directory, and `os` has been imported.